**I always send `temperature=0.2` for steadier output. Why does Claude reject it through the OpenAI SDK?**

Check which model you are calling. On Claude 4.7 and later models and Claude Mythos Preview, a `temperature` under 1 returns a 400 error, and 0.2 falls in that range. The fix on those models is to drop the field from the request.

More generally, Anthropic's OpenAI SDK compatibility layer for the Claude API treats `temperature` as a value from 0 to 1, both ends included. A number above 1, such as 1.5, is capped and handled as 1. Also avoid sending `temperature` together with `top_p`, because that combination returns a 400 error.